**`BetaRefusalFallbackMiddleware` versus the `fallbacks` parameter**

`BetaRefusalFallbackMiddleware` provides refusal fallback from the client side: it is registered on the SDK client. Its counterpart, the beta `fallbacks` request parameter, works on the server, where the Claude API re-runs a declined request on another model in the same call. The middleware is the one to use on Amazon Bedrock, Vertex AI and Microsoft Foundry, none of which offer `fallbacks`. It is also the choice on Claude Platform on AWS, for which the docs do not list the parameter.